**We cached Slack channel and workspace IDs from the Claude Tag API months ago, assuming they were permanent. Now some return 404. Should we purge them?**

Not automatically, and the IDs aren't guaranteed to be permanent. In the Claude Tag API (beta, Claude Enterprise organizations only), a `404` on a stored channel or workspace ID means that the resource was removed or got another ID. Look up the current one: find the workspace in your list of workspaces, or find the channel by Slack's own IDs.

There is one case where you should hold on to what you stored. If the request to list your workspaces fails too, the stored ID might still be valid. Keep it and fix that error first.